The Action Items sheet is part of the close packet, the final month-end artifact produced by the month-end-prep skill in Anthropic's small-business plugin. Open items that the business owner has deferred belong on this sheet. The skill says such items should appear there and should "not be silently dropped", so a flag the owner postpones during the close still shows up in the exported packet.